Timing decides how an Enterprise Frontier Safeguards (EFS) S3 storage stack can be corrected. Until "Test setup" passes, a bad `RoleDigest` is repaired by removing the stack along with its unused bucket and redeploying. After that, Anthropic loses the bucket if `BucketName`, `OrganizationId` or `UserProfileId` is changed. A naming slip does no damage: CloudFormation reports an `Fn::Select` error and nothing is modified. A stack named some other way cannot receive the template at all, and should be kept as it is while you contact Anthropic. The name the template expects is `anthropic-storage-<RoleDigest value>`.